**`http` connector addresses in Claude for M365**

An `http` address doesn't work for an MCP connector in the Claude for M365 add-in on third-party platform deployments. The add-in's page uses `https`, so the browser blocks requests from it to an address like this one:

```
http://tools.example.com/mcp
```

The add-in then gets no response, one cause of errors such as "Failed to fetch" or "Load failed". Two changes fix it: serve the MCP endpoint over `https`, and list the `https` address for the connector.